`mcpPersistentAlwaysAllowEnabled` is a managed configuration key that Claude Desktop v1.24012.9 (2026-07-24) added for third-party (3P) deployments. It lets admins disable the persistent "Always allow" approvals for MCP (Model Context Protocol) tools. Session-scoped approvals, which apply only within a session, remain available when the persistent ones are disabled.